Keeping credentials out of the code is the rule for Go programs that call the Claude API: a key should never be hardcoded. During local development the Go SDK can find credentials in the environment by itself, and the call that does so is preferred:

```go
client := anthropic.NewClient()
```

If circumstances require injecting one specific key, and only then, the client is built with `option.WithAPIKey`, as in `anthropic.NewClient(option.WithAPIKey("your-api-key"))`.